**Settings in a personal registry branch have no effect**

Ines, a backend developer, prefers the `ssh.exe` that came with Git for Windows. She writes `sshClientPath` and `sshTransport` under `HKCU`, the current user's registry branch, and then tries her own configuration file. Claude Desktop still won't let Git's client connect her SSH remote sessions.

Claude Desktop lets a non-Microsoft OpenSSH client make the connection only if both values come from machine policy (`HKLM\SOFTWARE\Policies\Claude`) or from the bootstrap server that machine policy names. Values from a user's own configuration file or from `HKCU` don't count. Neither do values from an admin console organization that her own sign-in points the device to. Ines asks IT to set the client's path and `system-openssh` in machine policy. That needs Claude Desktop 3.6556.1 or later and a device with one user.